`order` is an optional String argument of the `anthropic_beta_organization_webhooks` data source in the Anthropic Terraform provider. It sorts the returned webhook endpoints by `created_at`, the time each endpoint was created. The accepted values are "asc" and "desc". When the argument is omitted, it defaults to `desc`, which puts the newest endpoint first. Stating the default explicitly inside the data source's block looks like this:

```hcl
order = "desc"
```